A reviewer on my pull request asked: "Shouldn't we reject a `left_click` that arrives without a position? It looks malformed." We run `computer_toolset_20260801` through the Claude API in Python. Is the reviewer right?

No, that call is valid. For the computer use tool's `left_click` member, `coordinate` is an optional input, and leaving it out means "click wherever the cursor already is." Read it with `.get()` so that a missing key yields `None`, then branch on that:

```python
def click(coordinate=None):
    if coordinate is None:
        return "clicked at current cursor"
    x, y = coordinate
    return f"clicked at ({x}, {y})"

result = click(tool_input.get("coordinate"))
```

The strings stand in for real mouse control. When a coordinate is present, it is expressed in the pixel space of the screenshots you return.